An agent that drafts video game quest scripts sends each script to a save tool, with the arguments streaming as Claude writes. Its loop retries the identical request whenever a response ends unexpectedly, and it often fails the same way twice.

When a tool uses `eager_input_streaming` on the Claude API, its input is unbuffered and may be cut off by any `stop_reason` other than `tool_use`. No tools should run in those cases, and each reason calls for its own response:

| `stop_reason` | Action |
| --- | --- |
| `max_tokens` | Retry with a higher `max_tokens` |
| `model_context_window_exceeded` | Shorten the conversation |
| `refusal` | Stop |
| `schema_enforcement_failed` | Stop |
| `pause_turn` | Continue the turn without running any tools |

The quest agent replaces its blanket retry with a branch on these values. It saves a script only when the stop reason is `tool_use` and the input passes schema validation.